**Anthropic Console prompt generator**

The prompt generator is a feature of the Anthropic Console, Anthropic's developer console, announced on May 20, 2024. A user describes what they want to achieve, and Claude writes a production-ready prompt template for that goal. To do so, Claude applies prompt engineering techniques such as chain-of-thought reasoning, in which a model is given time and space to collect its thoughts before answering. Anthropic describes the intended output as an effective, precise and reliable prompt.